Halfway through a script that labels visitor comments for a science museum, a developer starts writing a helper to dig the JSON text out of Claude's reply and load it by hand. The request already asks for a fixed shape, so the helper feels redundant.

The Python SDK has already done that parsing. With structured outputs, the Claude Platform feature that makes a response follow a JSON schema, a `client.messages.parse()` call given a Pydantic model in `output_format` exposes the parsed result as `response.parsed_output`:

```python
from pydantic import BaseModel

client = Anthropic()


class Classification(BaseModel):
    category: str
    sentiment: str


response = client.messages.parse(
    model="claude-opus-5-6",
    max_tokens=1024,
    output_format=Classification,
    messages=[{"role": "user", "content": "Classify this feedback: The planetarium show was wonderful."}],
)

print(response.parsed_output)
```

The museum script can drop its helper and take the category and sentiment from `response.parsed_output`.